Engineers at Carlos's company keep asking why they can't hand Claude a stream of tasks to run in parallel. Carlos is an Owner of their Enterprise organization.

They want Projects, in public beta, where Claude starts a thread for each task. On Team and Enterprise plans an Owner turns on three settings, in this order:

1. **Cloud sessions**, at **Organization settings > Claude Code**.
2. **Chat and Cowork unified**, at **Organization settings > Capabilities**.
3. **Project coordinator**, at **Organization settings > Projects**. On a Team plan it can be on by default.

Carlos should check the organization and seat requirements first. Projects aren't available to some organizations, including those with HIPAA enabled, Zero Data Retention, customer-managed encryption keys, or some custom data retention settings. On Enterprise, members need a seat type other than **Lite**, such as **Standard** or **Chat**.